**Where does the "noise" figure come from when you benchmark Claude API speed changes on an eval? Some standard percentage?**

You measure it on your own workload. In a measured latency search (many latency changes compared on an eval), the unchanged setup, called the baseline, runs twice side by side over the same tasks. The gap between those two runs is the noise, and you read it twice: once in seconds and once in quality.

Since this happens before any comparison, the decision rules can be written with real numbers in them instead of blanks. That baseline run does two more jobs. It feeds the pricing of the plan, and it feeds the eval check that comes before every search.